When a support team needs to hand a problem to engineering, product, or leadership, the handoff can take the form of a structured escalation brief. Building one involves collecting context, laying out reproduction steps, judging the business impact, and choosing who should receive it. Anthropic covers this job with customer-escalation, a skill in the customer-support plugin published in the anthropics/knowledge-work-plugins repository on GitHub.